**Troubleshooting: filters on List Users in a Claude Enterprise organization**

These entries concern `GET /v1/organizations/users`, the Claude API's beta endpoint for listing an organization's members.

**A role filter copied from a Console organization is being reused for Claude Enterprise.**
The values that `roles[]` accepts depend on the organization type. A Claude Enterprise organization takes `user`, `owner`, `primary_owner`, `membership_admin` and `managed`. Values such as `admin` or `developer` are outside that list, so replace them with roles from the Enterprise set.

**A value from the `role` type is assumed to be a valid filter everywhere.**
The `role` field on a returned user has the type `BetaOrganizationRole`, which has nine possible values: `admin`, `billing`, `claude_code_user`, `developer`, `managed`, `membership_admin`, `owner`, `primary_owner` and `user`. That list spans both organization types. Five of the nine apply as filters in Claude Enterprise.

**Filtering on `owner` does not return the primary owner.**
The filter keeps users whose `role` equals a supplied value, and `owner` and `primary_owner` are separate values. Since `roles[]` is repeatable and its values are combined with OR, send both:

```bash
curl -G https://api.anthropic.com/v1/organizations/users \
    --data-urlencode 'roles[]=owner' \
    --data-urlencode 'roles[]=primary_owner' \
    -H 'anthropic-version: 2026-10-21' \
    -H "Authorization: Bearer $ANTHROPIC_API_KEY"
```

**A lookup passes a person's name to `email`.**
The optional `email` parameter filters by user email and requires email format. Supply an address such as `user@example.com` in place of `Jane Doe`.